A timeout of 40 minutes falls inside the general range of 15 to 60, but it is the wrong choice on Claude Models on Google Cloud (Anthropic managed). Requests there can end after 30 minutes and return no resumption token, so a pause planned for minute 40 may never happen. The range to use on that platform narrows to 15 through 29. The number goes, as an integer, in the top-level field `server_timeout_minutes`, and the request must also carry the beta header for Resumable Messages (`resumption-2026-10-08`).

```json
"server_timeout_minutes": 15
```